**Q: So my agent in Claude Managed Agents has been saving memories for weeks, and the store is getting messy: the same note several times, things that aren't true anymore. Is there anything built in that tidies it?**

Look at Dreams, which became available for Claude Managed Agents as a research preview on May 6, 2026. A dream takes two inputs: an existing memory store and transcripts of past sessions. From those it produces a reorganized output memory store in which duplicates are merged, stale entries are replaced, and new insights are surfaced.

Two things stand between you and trying it. Dream endpoints are gated by the `dreaming-2026-04-21` beta header, and you have to request access, which you can do at https://claude.com/form/claude-managed-agents.